**A one-line policy file that switched off the sandbox limits**

Diego runs IT for a robotics startup on Claude Desktop on third-party (3P). Its Claude Desktop policy sets sandbox limits and lists the allowed MCP servers. On a test laptop that never had administrator rules for Claude Code, he created a file holding only a proxy variable. Afterward, Code sessions no longer followed those limits.

His file became the laptop's first Claude Code managed settings, an administrator policy separate from the Claude Desktop configuration. When such settings are created without `parentSettingsBehavior` set to `"merge"`, Claude Code by default ignores the managed policy values that Claude Desktop supplies, even if the settings hold only one unrelated key.

For first settings, Diego includes both his key and the merge setting:

```json
{
  "parentSettingsBehavior": "merge",
  "env": {
    "HTTPS_PROXY": "http://proxy.example.com:8080"
  }
}
```